Priya coordinates a neighborhood gardening club with paid membership. She needs a sign-up form, a way to collect dues and control over who has access. Her worry is that an AI tool will produce a first draft and then leave the rest to a programmer.

The Claude marketplace listing for Jotform App Builder, a connector for building no-code apps in Claude, says the work goes further than a first draft. According to the listing, users can do the following without coding or leaving the chat:

- customize layouts
- add forms and widgets
- manage users and permissions
- configure payments and workflows
- publish and share the app

Priya's needs match those items. The sign-up form falls under forms, dues under payments, and access under users and permissions. She would ask for each in the conversation, then ask to publish and share the app.